High-volume clause extraction and judgment-heavy reading are split between two skills in Anthropic's claude-for-legal corporate-legal plugin. Bulk contract review goes through `ai-tool-handoff` when the team's practice configuration says Luminance or Kira is in use. Side letters, amendments and other documents that such a tool has trouble with stay with the skill meant for the "judgment layer," which is not intended as a substitute for bulk AI review. That skill is `diligence-issue-extraction`.